**Adding an MCP server to Claude by URL**

No review by Anthropic is involved when a person connects Claude to an MCP (Model Context Protocol) server by typing in the server's URL. An individual user can do this, and so can an organization's Owner. It is one of three ways that people add a server to Claude, the other two being the directory and a plugin. A server added in this manner is called a custom connector.